Kenji is building a small admin page where team leads pick a colleague's role in a workspace from a dropdown. For now the menu holds labels he made up, such as "owner" and "viewer", and he needs the real choices before connecting it to anything.

The page will call the Claude API's Update Workspace Member endpoint, `POST /v1/organizations/workspaces/{workspace_id}/members/{user_id}`, which sets a user's workspace role. Its `workspace_role` body parameter accepts five values:

- `"workspace_admin"`
- `"workspace_billing"`
- `"workspace_developer"`
- `"workspace_restricted_developer"`
- `"workspace_user"`

Neither "owner" nor "viewer" is among them, so Kenji builds the dropdown from these five strings. Each begins with `workspace_`, and the plain developer role and the restricted developer role are separate values. When a lead picks the billing role, the page sends `{"workspace_role": "workspace_billing"}`.